**Reading just the final answer of a query (Python Agent SDK)**

For a program that wants only the finished answer from a `ClaudeSDKClient` query, the other messages in the Python Agent SDK's `receive_response()` loop can be skipped. It waits for the message that closes the response, confirms that `subtype` is `"success"`, and takes the value from `result`. That closing message is a `ResultMessage`, identified with `isinstance`.

```python
from claude_agent_sdk import ResultMessage


async def print_final_answer(client):
    async for message in client.receive_response():
        if isinstance(message, ResultMessage) and message.subtype == "success":
            print(f"New result: {message.result}")
```